**5-hour and 7-day spend limits in Claude for Government**

Each seat tier in Claude for Government sets two spend limits per user: a **5-hour** limit and a **7-day** limit. Reaching either one causes further requests to be refused until that limit resets. On the **Users** page, the **Usage** bars on a user's card show how much of each limit is currently used, and hovering over the bars reveals when each one resets.